**Scope and age decide between a domain entry and a federated connection**

When an allowed domain entry and a federated connection in Claude Tag cover the same host, compare where each one applies and when each was added. A channel-level entry wins over a workspace-level connection because its scope is narrower. At equal scope, the entry wins if it was added first. Treat a bundle delivered by a channel rule as channel-level in this comparison. Only requests that the entry allows are affected, and they leave without a token. Agent Proxy is the component that makes this choice.